Over an hour of back-and-forth, Ingrid taught Claude Cowork how she likes reviews written: which evidence matters to her, how direct the tone should be, what to leave out. She has been saving those corrections in a notes file to paste in again next quarter.

A skill makes the notes file unnecessary. A plugin skill in Claude Cowork, such as `/performance-review` from the Human Resources plugin, is a starting point that she can customize with her own practices and expertise. She can also save the work she has just done as a skill of her own. One prompt covers either route:

```
Make what we've done in this task so far into a skill, or edit the /performance-review skill with my feedback.
```

It takes a few minutes of conversation, and from then on the skill runs with Ingrid's standards.